**At my company three teams say "customer" and mean three different things. Does the data-context-extractor example handle that kind of confusion?**

It does, under the Entity Disambiguation heading of the example skill from `data-context-extractor`, in the `data` plugin of Anthropic's anthropics/knowledge-work-plugins repository. For the fictional company ShopCo, "Customer" can mean three entities, each mapped to a table and ID column:

- **User**: a login account that can browse and save items (`CORE.DIM_USERS`: `user_id`)
- **Customer**: a user with at least one purchase (`CORE.DIM_CUSTOMERS`: `customer_id`)
- **Account**: a billing entity, which can have multiple users in B2B (`CORE.DIM_ACCOUNTS`: `account_id`)

The example then states the relationships with their join keys. User to Customer is 1:1, with `customer_id = user_id` for purchasers. Account to User is 1:many, joined on `account_id`.